**Worked example: a directory full of repositories under Anthropic Sandbox Runtime**

Suppose a developer on Linux keeps hundreds of git clones directly inside one folder and runs a command there through Anthropic Sandbox Runtime (srt) with `allowWrite: ["."]`. The configuration is short, yet the wrap can fail.

The cause lies in srt's mandatory deny paths, the sensitive files and directories that it write-protects automatically. To find them, srt scans subdirectories of allowed write paths with `ripgrep`, by default 3 levels deep. That depth catches a dangerous file down to `a/b/.bashrc`, and a dangerous directory or a repository's hooks and config one level higher, as in `a/.vscode`, `a/.claude/commands` and `a/.git/hooks`. Each clone directly in the folder then costs four mounts: its hooks, its config and the two directories above them.

`bubblewrap`, which builds the Linux sandbox, parses no more than 9000 arguments, or about 3000 mounts. At four mounts apiece, some 730 repositories reach the limit by themselves, without appearing in any configuration list. Past the limit the wrap fails with an error, just as it does for a command too long for one argument.

The error states how many of the arguments belong to mandatory deny paths. A library caller receives it as a `LinuxSandboxProfileError`, exported from the package root, and should tell cases apart by the `LinuxSandboxProfileErrorCode` on `.code`, not by the message. It means the configuration expands to a profile this host cannot run; the codes `command_too_long` and `nul_in_path` also fire on the embedding program's input.

The count falls if the command runs from a directory holding fewer repositories or `allowWrite` names fewer of them. A lower `mandatoryDenySearchDepth` (range `1` to `10`) leaves the deeper ones unprotected, though files in the working directory are always protected.